**How do the Zoom plugin's Node.js meeting helpers handle failed API calls?**

All three follow one pattern. In the rest-api skill of the Zoom plugin, a Claude plugin in anthropics/knowledge-work-plugins, the helpers `createMeeting`, `updateMeeting` and `getMeeting` call the Zoom REST API with `fetch`. If `response.ok` is false, each parses the response JSON and throws an Error that includes the API's `error.message`. Only the prefix differs: "Failed to create meeting", "Failed to update meeting" or "Failed to get meeting". This is the check in `createMeeting`:

```javascript
if (!response.ok) {
  const error = await response.json();
  throw new Error(`Failed to create meeting: ${error.message}`);
}
```